An event planner emailed six caterers an invitation to a shared menu plan made in Claude. A week later she is still phoning each one to ask whether they got in, and she asks her administrator for a faster check.

The Compliance API activity feed, `GET /v1/compliance/activities`, records `claude_artifact_invite_accepted` when someone outside the organization signs in with a verified account, accepts an invitation to an artifact and can now open it. The activity is recorded in the artifact owner's organization.

The person who accepted is identified by `invitee_user_id`. The record also carries `claude_artifact_id`, `claude_artifact_invite_id` and `invitee_email`, the address the invitation was sent to. If a caterer accepted with an account that has a different address, `invitee_email` is a placeholder ending in `@accepted-by-link.invalid`. The `claude_artifact_invite_created` activity with the same invitation ID then has the address.